When code reaches Claude Haiku 4.5 through the InvokeModel or Converse APIs on the Amazon Bedrock `bedrock-runtime` endpoint, the ID to pass is `global.anthropic.claude-haiku-4-5-20251001-v1:0`. For the Amazon Bedrock offering listed apart from that endpoint, the same model goes by `anthropic.claude-haiku-4-5`. Deployments on Microsoft Foundry, and those on Claude Platform on AWS, identify it without any prefix or date, as `claude-haiku-4-5`.